**Q: Capacity planning for Claude on Bedrock: what are the token ceilings, and are request counts raised the same way?**

Tokens and requests are handled separately. Claude in Amazon Bedrock (`bedrock-mantle`) starts with a default quota of 2 million input tokens per minute (TPM). You can ask for as much as 5 million input TPM and 500,000 output TPM, and requests within those figures need no additional Anthropic approval. For example, going from the default to 3 million input TPM falls inside that range.

Requests per minute (RPM) is a different limit. AWS enforces it on the Bedrock side, and you contact AWS Support to have it adjusted.